A mention of `@Claude` in a channel shared with another company can get no reply and no notice explaining the silence. Slack Connect is the name for such shared channels, and this is Claude Tag's default behavior in them. The value responsible is **Restrict**, and either of the other two values, **Channel only** or **Full access**, lets Claude respond. All three belong to one setting, **How should Claude work in channels with guests**, which controls guest channels and Slack Connect channels together.